Lucía edits a nonprofit's newsletter and does not write code. She has a house style guide, and she wants her agent's drafts checked against it before they reach her. She assumes that automatic checking requires a program she cannot build.

No program is needed. Agent Skills, which are task instructions written in a `SKILL.md` file, use a pattern called a validation loop: the agent does the work, runs a validator, fixes problems, and repeats until validation passes. A reference document can serve as the validator. The skill simply instructs the agent to check its work against the reference before finalizing. Lucía saves her guide in the skill's `references/` directory and adds:

```markdown
Before finalizing, check the draft against `references/style-guide.md`.
Fix any issues and check again until the draft passes.
```